Claude Code v2.1.251 widened what a background session could edit. A background session is a full Claude Code conversation that keeps running without a terminal attached, managed from agent view (`claude agents`, in research preview). As of that release, Claude could edit files inside a linked git worktree from a background session that hadn't moved into a worktree, and the subagents Claude spawned in that session could do the same.